**Am I right that, with NumbersGame MCP, Claude is supposed to say so when a client's QuickBooks Online or Xero setup can't provide what I asked for?**

That matches what the NumbersGame MCP listing in the Claude marketplace claims. The wording is: "Claude tells you plainly when a company's ledger or subscription tier can't answer a request, rather than guessing." Two causes are named there. One is the company's ledger, and the other is its subscription tier. In either case, the listing says, you get a plain statement that the request can't be answered instead of a guess. The listing does not tie this claim to a particular Claude model version.